**Q: Can I drop our Limble secret into the chat so Claude for Manufacturing can hook up the connector for me?**

No. The plugin never accepts credentials from chat. If you paste one anyway, its `secret-config.md` directs the skills to tell you three things. First, the credential has touched the transcript, so it must be rotated. Second, connector authentication happens in Claude's connector settings or in the environment, never in chat. Third, nothing was done with the secret you pasted. The plugin does have a profile route that stores values you give during onboarding, but that route is for commercial rates only, such as labor or burden, and it does not extend to tokens or secrets.